**Reply to a colleague: "Why can't I list this project's cloud sessions?"**

You asked why `project_ids[]` keeps failing on `GET /v1/compliance/apps/sessions/remote`, the Compliance API endpoint on Claude Platform that lists remote (cloud) sessions. You ran into three separate 400 `invalid_request_error` responses.

Your first request named two organizations and one user. The project filter needs exactly one `organization_ids[]` value and cannot appear beside `user_ids[]`. Both are quick to correct.

Your second request failed with `project_ids[] does not take this kind of project yet.` That project is a classic one. The filter accepts only valid IDs of projects in the new projects experience, and no change of parameters makes a classic ID acceptable.

Your third request named four newer projects and was told that they have too many sessions. The ceiling is 5,000 sessions, counted across all the projects in the request. Splitting the four over several requests works if each request stays at or under that total. If a single project exceeds it, the message changes: its second sentence opens with `List without project_ids[]`, since there is nothing left to split.

The classic project and any oversized project share one workaround. Every remote session reports its project in `claude_project_id`, so list without the filter and keep the sessions whose value equals the project ID you want. Treat that result with care, because the list without `project_ids[]` omits some sessions. Use the filter wherever the API accepts it.